# Questions and Answers: Zoom Meetings in an Electron App

The answers below reflect `zoom-meeting-sdk-electron`, a skill of the partner-built Zoom plugin in Anthropic's `knowledge-work-plugins` GitHub repository.

**Which phrases does the skill list as triggers?**
There are six: "electron meeting sdk", "zoom meeting sdk electron", "embed zoom in electron", "electron zoom bot", "zoom node addon" and "zoom raw data electron". The same front matter, the settings block that opens the skill file, carries the line `user-invocable: false`.

**What sits underneath the Electron wrapper?**
The native Zoom Meeting SDK does. By the skill's account, the wrapper is built on that native SDK and uses Node addon bridges.

**What architectural model does the SDK follow in Electron?**
The skill calls it a service/controller/event model and explains it in `concepts/sdk-architecture-pattern.md`.

**Can a developer assume that a feature works the same everywhere?**
No. One of the skill's core notes reads, "Feature support differs by platform/version; check module docs before implementation." Support on one platform or version does not settle the question for another, so the check belongs ahead of the coding.

**Which patterns get a security warning for production?**
Two are singled out: raw data patterns and IPC (inter-process communication) patterns. The skill says that both need explicit security hardening when a Zoom Meeting SDK Electron app runs in production. Raw data integration is within the skill's stated scope, so an app that uses it falls under this warning.